`{"type": "adaptive", "display": "summarized"}` is the `thinking` value in Anthropic's Python example for streaming thinking summaries on the Claude API. Its `display` key asks for a summary of Claude's thinking in the stream. The example pairs it with the model `claude-opus-5-6` and a `max_tokens` of 16000, and sends it through `client.messages.stream(...)` on an `anthropic.Anthropic()` client.

```python
client = anthropic.Anthropic()

with client.messages.stream(
    model="claude-opus-5-6",
    max_tokens=16000,
    thinking={"type": "adaptive", "display": "summarized"},
    messages=[{"role": "user", "content": prompt}],
) as stream:
    for event in stream:
        print(event.type)
```